# Decision Guide: Campaign Embed or Entry ID for Zoom Virtual Agent on the Web

A web page can launch Zoom Virtual Agent chat in two ways, through a campaign embed or through an entry ID. Both are covered by "Zoom Virtual Agent SDK - Web", the skill named `virtual-agent/web` in the partner-built Zoom plugin, which Anthropic's knowledge-work-plugins repository hosts on GitHub. Besides chat launch, the skill deals with event-driven controls, user context updates and CSP-safe deployment, where CSP stands for Content Security Policy.

**If minimizing user friction is a priority:** choose the campaign embed. The skill lists this among its hard guardrails: "Prefer campaign embed over entry ID when minimizing user friction is a priority."

**If that condition does not apply:** the guardrail states no preference. It is tied to the friction goal, and entry ID launch remains part of what the skill covers. Its linked file `examples/campaign-and-entry-patterns.md` is named for both patterns.

**Timing rules to plan for:** two further guardrails govern when the SDK may be called.

- Put calls behind a readiness check. The skill offers `zoomCampaignSdk:ready` and `waitForReady()` as alternatives, so either one can serve as the gate.
- Hold back `show`, `hide`, `open` and `close` until initialization of the SDK has happened. Calling them earlier breaks the guardrail.